**Keeping expensive commands out of migration loops**

Compiler runs, long-running test commands and mutating version-control operations are expensive, so a migration can deny them inside its loops through configuration. A Claude Code session stopped by such a denial is expected to flag it rather than find a workaround. A cheap typecheck (`tsc`, `go vet`) can be allowed into the loop per Step 4 of the README, but only through an edit to settings.json at a gate; bypassing a live deny is never the method. Anthropic's Claude Code Migration Kit implements the bans in `templates/settings.json` and states the rule in its CLAUDE.md.